**Decision Guide: Does CAISey Match Your Work?**

CAISey can be added to Claude from Anthropic's Claude marketplace (claude.com/marketplace/plugins/caisey). It opens the alternative investment products data made available on the CAIS platform to that platform's users. The checks below compare a reader's situation with what the CAISey listing states.

1. **Check your role.** The listing addresses financial advisors who are CAIS platform users. Both conditions are part of the description, so an advisor who does not use the CAIS platform falls outside the audience it names.

2. **Check the products.** CAISey is described as covering alternative investment products available on the CAIS platform. The listing makes no claim about products offered elsewhere.

3. **Check the task.** Evaluating and comparing products quickly is the help that the listing promises. An advisor on the CAIS platform who is weighing two of its alternative investment products against each other has the kind of task it describes.

4. **Check the origin of the information.** According to the listing, CAISey uses plain-language information, and the materials behind it are ones that asset managers have made available.

5. **Check the tools.** Four are named on the marketplace page: `ask_caisey`, `get_caisey_session`, `list_caisey_sessions` and `render_citation_page`.

A financial advisor who uses the CAIS platform and needs to compare the alternative investment products available there fits the description, and can start from the "Add to Claude" link on the listing.